**A designer moves to another project**

After a reorganization, Tomás no longer works with one of the designers who had access to his design-critique plugin, a bundle of skills and connectors in Claude. He considers deleting it and rebuilding it for the remaining people.

Deleting is the wrong tool here, because deleting a Claude plugin removes it for everyone it was shared with. On Team and Enterprise plans, the owner can remove a single recipient at any time:

1. Click the "..." button next to the plugin, then select "Share."
2. Click the "x" next to the person or group to remove.

The plugin is removed from their list right away. Had the designer left the organization, Tomás wouldn't have needed to do anything, since anything shared with a member is removed automatically when they leave.